# Five misconceptions about data terms in Claude Managed Agents

Most of these concern self-hosted Claude Managed Agents, where you run the server, database, and sandboxes. Its inference provider is the service that answers the server's model calls.

**"On Microsoft Foundry, only Microsoft's terms matter."**
Microsoft's terms do apply to your use of Foundry. Anthropic's data use terms apply to the model calls as well.

**"Choosing Foundry's other hosting option removes Anthropic's terms."**
Foundry has two hosting options, and Anthropic's data use terms apply to the calls under either.

**"On Amazon Bedrock or Google Cloud, retention follows our Anthropic agreement."**
For a self-hosted server that calls Amazon Bedrock or Claude Models on Google Cloud (Google managed), your organization's agreement with that cloud provider applies. Its data retention terms come with it. One thing doesn't vary by platform: a model that has its own data retention requirement is subject to it wherever the model is offered.

**"A model gateway settles which terms apply."**
A model gateway passes the server's calls on to a provider, and the terms depend on which provider that is. A gateway that routes to Claude Models on Google Cloud (Google managed) puts the calls under your agreement with that cloud provider.

**"Self-hosted sandboxes keep transcripts away from Anthropic."**
Self-hosted sandboxes are a different arrangement: you host the sandboxes and nothing more, while Anthropic runs the rest. Whenever Anthropic runs Claude Managed Agents, it stores transcripts (session histories) until you delete them. A legacy zero data retention (Legacy ZDR) arrangement doesn't cover those transcripts.